`guardrail.input_tagging` is an option on Bedrock upstreams of the Claude apps gateway, added in Claude Code 2.1.316 (October 31, 2026). It wraps prompts in the input tags that the prompt attacks filter of an Amazon Bedrock guardrail needs. With the value `all_messages_and_system`, the system prompt is tagged as well.